On Claude Platform, customer-managed encryption keys (CMEK) with Azure Key Vault need a workspace that retains data. A new workspace is the ideal choice, because whatever data already exists in a workspace stays under Anthropic's key. Have the workspace ready before you start the setup. An older workspace that retains data meets the requirement, but its existing data doesn't move to your key.